**An engineer sent me OAuth values. What do I click?**

*I'm Primary Owner, not technical. I have five values for "Tunnel OAuth configuration" on our Claude Enterprise MCP tunnel.*

In claude.ai, open **Organization settings > Connectors**, then:

1. Remove any existing connector for this server. Each member then has to connect again.
2. Click **Add** or **Add connector**, select the custom connector option, and pick **Web** if asked.
3. Enter the URL (the MCP server's tunnel hostname plus its path), the name and the authentication settings.
4. Open **Advanced** if present. With OAuth as the **Sign-in method**, turn on **Tunnel OAuth configuration** under **OAuth client**.
5. Enter the values and any client ID, then click **Add**.

Proofread first. You can correct a value later only by removing the connector and adding it again.